**GitHub API and file tools need explicit permission**

For GitHub API operations and for advanced file manipulation, no server setup is required: one MCP server exists for each purpose from the start. A step remains for the workflow author, though, who has to name the wanted tools in `--allowedTools`, passed via `claude_args`, before they are allowed. The two servers, the GitHub MCP server and the file operations server, are the defaults that Claude Code Action (`anthropics/claude-code-action`) configures on its own.